**Q: I maintain a computer-use library that supports several models and clouds. Where exactly does `computer_20251124` fail?**

It depends on both model and platform. The tool type returns a 400 in these cases:

- **Claude Opus 5.5:** on the Claude API.
- **Claude Sonnet 5.5:** on the Claude API and Google Cloud. Amazon Bedrock still accepts the earlier tool for this model.
- **Claude Opus 5.6 and Claude Sonnet 5.6:** rejected, Amazon Bedrock included.

The message names the model, for example `'claude-sonnet-5-5' does not support tool types: computer_20251124.` In each failing case, swap the `tools` entry for the newer toolset:

```json
{"tools": [{"type": "computer_toolset_20260801"}]}
```

Note that the Bedrock allowance for Claude Sonnet 5.5 does not carry over to the 5.6 models.